**Q: I wrote a Claude Agent SDK hook that denies file paths starting with `/etc`. How can I prove it actually blocks something?**

Trigger it and read the message stream. First, register the callback under `PreToolUse` (the event before a tool call) with a `Write|Edit` matcher, the pattern that limits it to those two tools. In Python, with `block_etc_writes` standing for your callback:

```python
options = ClaudeAgentOptions(
    hooks={
        "PreToolUse": [HookMatcher(matcher="Write|Edit", hooks=[block_etc_writes])]
    }
)
```

Next, ask the agent to create a file under `/etc`. Find the Write tool's result in the message stream. It contains the text your callback returned as `permissionDecisionReason`. If the callback returned `"permissionDecisionReason": "Writing to /etc is not allowed"`, the result contains `Writing to /etc is not allowed`.